**Start cheap and upgrade later?**

*My habit with any LLM feature is to prototype on the smallest model and move up only when it fails. Same plan for summarizing legal documents with Claude?*

For this job, reverse the habit. Legal summaries have to be accurate, so the recommended starting point is Claude Opus 5.6 (`claude-opus-5-6`). The reason to step down is cost: when your documents are long enough, or numerous enough, that the bill becomes a concern, try a smaller model such as Claude Haiku 5.5 (`claude-haiku-5-5`). One detail matters when you price that move. Claude Haiku 5.5 charges higher long-prompt prices once a prompt is over 100,000 tokens, and a long agreement can cross that line.